A long response sent through the Telegram plugin for Claude Code arrives as several chunks, and the owner can choose how they attach to the message that prompted them. Threading each chunk under the inbound message is the `all` option, and sending each one standalone is `off`. By default the plugin uses `first`, which threads the opening chunk only. These three values belong to the `replyToMode` config key.